**Decision guide: can you open Claude's connector dashboard?**

Anthropic's Claude changelog entry of June 8, 2026 introduced a public beta dashboard that reports how a published connector performs. These questions determine whether you can use it.

**Is your connector published in the directory?** The dashboard is for connectors published in Claude's connector directory. If yours has not been submitted, the same changelog entry announced that you can submit connectors to the directory from inside Claude.

**Which plan are you on?** A Team or Enterprise plan is required.

**What access do you hold?** You need Admin or Owner access on that plan. If you are on Enterprise and have neither, an Enterprise Owner can delegate access to you with a custom role. Anthropic describes this delegation as something Enterprise Owners can do.

**Where do you go?** The dashboard is on the Submissions page.

**Which figures do you need?** For questions about reliability and speed, read the Health figures. They consist of a health score, error rates, and latency, and they include error breakdowns for each tool. For questions about uptake, read the Adoption figures, which track active users, total tool calls, and directory rank over time.

The dashboard was announced as a public beta, and these access conditions are the ones that Anthropic gave with that announcement.